Even with a plugin removed everywhere it was added, a session that Claude already has running in Slack might still hold it. Getting to that point takes several moves: delete the plugin from pipeline-sent lists first so it doesn't come back, find which Bundles contain it by listing them and reading their plugins, and update each one without it. Some Bundles can't be changed by API, so handle those, and other attachment places, in claude.ai. This is the procedure for stopping a plugin in Claude Tag, whose Bundles load plugins and whose API is an Enterprise-only beta.